**Q: Just curious as a hobbyist: when people chat with Claude Haiku 4.5 on claude.ai, there must be some standing instructions behind it. Can I read them anywhere?**

Yes. The term to look for is "system prompt", and Anthropic makes the one for Claude Haiku 4.5 public. You'll find it in the release notes of the Claude Platform documentation, on the system prompts page, and this link points to the Haiku 4.5 entry:

https://platform.claude.com/docs/en/release-notes/system-prompts/overview#claude-haiku-4-5

Note what that text covers: it is the system prompt that Claude Haiku 4.5 uses on claude.ai and in the Claude apps. Don't confuse it with the similarly named system card, a separate document about the model's safety evaluations and deployment decisions.